**Is Claude Platform on AWS handled by one of the Bedrock classes?**

*We've called Claude on Amazon Bedrock from Ruby for a while. A new project is on Claude Platform on AWS. It's all AWS, so I assume I keep using a Bedrock client?*

No, it has a class of its own. In the Anthropic Ruby SDK, Claude Platform on AWS is reached with `Anthropic::AWSClient`, and it is available in beta. The class is part of the main `anthropic` gem and also requires the `aws-sdk-core` gem:

```bash
bundle add anthropic
bundle add aws-sdk-core
```

Then tell the client which workspace to use. Either pass `workspace_id:` to the `Anthropic::AWSClient` constructor, or set the `ANTHROPIC_AWS_WORKSPACE_ID` environment variable. The Bedrock classes are for the Bedrock endpoints.